Keeping a production MCP server away from agents it shouldn't serve can rest on two independent limits. The TypeScript MCP server quickstart for Claude Managed Agents (anthropics/claude-quickstarts) treats its `ALLOWED_AGENT_IDS` allowlist as the backup, and wants the primary scoping to come from the API key itself. That key should be issued from a workspace containing nothing but the agents meant to be exposed, which the quickstart calls a dedicated workspace.